**Batch processing with loops: one script for a list of items**

Batch processing with loops is the programmatic tool calling pattern for jobs that need one tool run against many inputs. Programmatic tool calling lets Claude call your tools from code in a code execution container, and it requires tool version `code_execution_20260120` or later on the Claude API. With a supported model such as Claude Sonnet 5.6, Claude writes a single script whose loop awaits the tool once per item. A workload of N items, for instance N sales regions, then costs 1 model round trip where separate calls would cost N.

```python
results = {}
for region in regions:
    rows = json.loads(await query_database({"sql": f"<sql for {region}>"}))
    results[region] = sum(row["revenue"] for row in rows)
```